Anthropic's study of Claude Code permissions, run with 1,053 paid testers and reported in August 2026, found that human reviewers did worse as sessions got longer. Testers blocked about 17% of dangerous commands early in a session, but only about 5% after 50 or more prior prompts. Auto mode, Claude Code's classifier-based alternative to permission prompts, kept a flat block rate regardless of session length.